`description` is a grouping of `/v1/organizations/cost_report`, the cost endpoint of the legacy Usage and Cost API for Claude Console organizations. Requesting it with `group_by[]=description` yields a detailed breakdown that includes parsed fields such as `model` and `inference_geo`. Code execution costs fall under the description `Code Execution Usage`. The usage endpoint, `/v1/organizations/usage_report/messages`, does not include code execution.

```bash
curl "https://api.anthropic.com/v1/organizations/cost_report?\
starting_at=2025-01-01T00:00:00Z&\
ending_at=2025-01-31T00:00:00Z&\
group_by[]=description" \
  -H "anthropic-version: 2026-10-21" \
  -H "x-api-key: $ANTHROPIC_ADMIN_KEY"
```